Hana administers video meetings for a university department. She wants to see which stored meeting files exist, get some overall numbers on them, and change whether one particular file gets removed automatically.

Three Archiving endpoints of the Zoom Meetings API match those tasks, as listed in the partner-built Zoom plugin's Meetings reference in Anthropic's anthropics/knowledge-work-plugins repository:

```
GET   /archive_files              listArchivedFiles
GET   /archive_files/statistics   getArchivedFileStatistics
PATCH /archive_files/{fileId}     updateArchivedFile
```

The first call lists archived files, and the second gets archived file statistics. The third updates an archived file's auto-delete status, with the file named by the `{fileId}` part of the path. Each path follows the base URL `https://api.zoom.us/v2`. The reference advises checking the Zoom API Hub operation page for exact scopes before implementation, so Hana looks up all three operations there.